**False alarms from a real-estate listing generator**

An on-call engineer is paged whenever a Go worker that writes property listings sees its Claude Managed Agents session end. The worker treats every error from the SDK's session tool runner, which executes allowed custom tool calls and sends their results, as a crash.

The runner is driven by ranging over `runner.All()`, which yields an error value on each iteration. One error is exempt from fatal handling: `anthropic.ErrSessionTerminated`. The worker tests for it with `errors.Is` and fails only on anything else:

```go
for _, err := range runner.All() {
    if err != nil && !errors.Is(err, anthropic.ErrSessionTerminated) {
        panic(err)
    }
}
```

`runner` comes from `client.Beta.Sessions.Events.NewToolRunner` and is closed with `defer runner.Close()`. With this check, the paging logic goes where `panic(err)` stands, and a terminated session no longer reaches it.